List Workspaces on Google Cloud (Anthropic managed) goes to the host `claude.googleapis.com`. The URL includes the Google Cloud project, the `global` location and `claudeOrganization/invoke` ahead of the path `/v1/organizations/workspaces`. Authentication is a bearer token printed by gcloud.

```bash
curl https://claude.googleapis.com/v1/projects/$ANTHROPIC_GOOGLE_CLOUD_PROJECT/locations/global/claudeOrganization/invoke/v1/organizations/workspaces \
    -H 'anthropic-version: 2026-10-21' \
    -H "Authorization: Bearer $(gcloud auth application-default print-access-token)"
```